`drawParticipant`, `drawImage` and `drawWebView` are the drawing methods in the Layers APIs of the Zoom Apps SDK (`@zoom/appssdk`). Each takes `x`, `y`, `width`, `height` and `zIndex`, plus one field for its content: `participantUUID`, `imageData` and `webviewId` respectively. The clearing methods include `clearParticipant({ participantUUID })` and `clearImage({ imageId })`.

```javascript
await zoomSdk.drawParticipant({ participantUUID: 'uuid', x: 0, y: 0, width: 640, height: 480, zIndex: 1 });
await zoomSdk.drawImage({ imageData: canvas.toDataURL(), x: 0, y: 0, width: 1280, height: 720, zIndex: 0 });
await zoomSdk.drawWebView({ webviewId: 'my-view', x: 0, y: 0, width: 400, height: 300, zIndex: 2 });
```